To shrink its records, a real-estate listing assistant stores only the readable text of each piece of Claude's reply. When a buyer returns, the code rebuilds the earlier turn from that text, including the part that held Claude's reasoning. The Claude API rejects the request with a 400 `invalid_request_error`:

```text
messages.{i}.content.{j}.thinking.signature: Field required
```

That reasoning part is a thinking block, and it arrives with a signature. The rebuilt copy lost the signature, which the API requires. Composing a replacement won't work either, because a thinking block can't be written by hand.

The developer changes the storage layer to keep each thinking block as the response delivered it, signature included. On the next request, the app sends back that original block and no longer reconstructs one from saved text.